An analyst at an insurance broker has a supplier assessment due on Friday. She looks for the add-on that a colleague at another company recommended, finds that her IT admin hasn't made it available, and assumes she has to wait.

She doesn't have to. The Operations plugin is optional for a vendor risk review in Claude Cowork. When an admin manages plugins and this one isn't available yet, she can skip that step, because the review prompt works without it. She gives Claude access to a folder with the vendor's documents and her risk framework, then sends:

```
Score this vendor's SOC 2, security questionnaire, DPA, and MSA against our risk framework. Write the review memo with a clear go or no-go and the required mitigations with owners. Cite the source document and section for every finding.
```